# How to collect or turn off OpenTelemetry spans in the Anthropic C# SDK for Bedrock

OpenTelemetry tracing records work as spans, and a tracer provider collects spans from the sources that you register with it. The Anthropic.Bedrock package of the Anthropic C# SDK gained native support for this tracing in version 0.14.0, released on 2026-10-14.

**Step 1: Check your package version.** Native tracing first appeared in 0.14.0. The release before it, 0.13.0 (2026-08-26), added support for Organization API endpoints and predates the tracing feature, so a project pinned at 0.13.0 has to upgrade.

**Step 2: Register the source.** To receive the SDK's spans, add this source name to your tracer provider, including the trailing asterisk:

```text
com.anthropic.sdk.csharp*
```

**Step 3: Disable tracing where you do not want it.** Two switches exist. In code, initialize the client with this setting:

```csharp
OpenTelemetry = false
```

Outside the code, set an environment variable:

```bash
export ANTHROPIC_OPEN_TELEMETRY=false
```

If the source is registered and no SDK spans arrive, look for either of these settings in the client's initialization and in the process environment.

**Step 4: Choose how far to upgrade.** One week after the tracing release, version 1.0.0 (2026-10-21) added support for the new API version 2026-10-21 and was marked as a breaking change. Moving from 0.13.0 to 0.14.0 gets you tracing without crossing that boundary. Moving to 1.0.0 or later means taking on the breaking change in the same upgrade, so plan it as its own piece of work.